Halfway through enrollment, a principal investigator learns that the protocol is being changed to describe a newly identified risk. Forty people have already signed up, and he asks whether their earlier signatures are enough. Under the consent guidance in Anthropic's clinical-trial-protocol skill (anthropics/healthcare repository), they are not. If a protocol is amended with new risks, re-consent is required: the amended informed consent form (ICF) is submitted to the institutional review board (IRB), and both currently enrolled and new participants sign the updated form.

The skill also sets out how consent is documented. The form is signed and dated by the participant, or by the participant's legally authorized representative (LAR), and by the person obtaining consent. The original stays in the study records, the participant receives a copy, and consent is documented in the medical record.